**What does "proxy refused the connection" mean when Claude Code opens an artifact?**

*Question:* I asked Claude to read one of my artifacts from my work laptop and Claude Code printed `artifact content fetch failed (proxy refused the connection: HTTP 407)`. Where does that come from?

*Answer:* Your proxy produced that refusal. Claude Code shows the message when Claude reads an artifact through the proxy you set in `HTTPS_PROXY` or a related proxy variable, and that proxy declines to open a tunnel to the artifact's content host. It comes in forms like these:

```text
artifact content fetch failed (proxy refused the connection: HTTP 407)
artifact content fetch failed (proxy refused the connection: HTTP 403)
the proxy refused the connection to the artifact's content host (HTTP 502)
```

The HTTP status in the message comes from the proxy, and each status points at a different fix.